**`usage.cache_creation_input_tokens`, `usage.cache_read_input_tokens` and `usage.input_tokens`**

These counters come back on the response from `client.messages.create` in the Claude API TypeScript SDK, and together they verify prompt caching, the feature that reuses a matching request prefix. `cache_creation_input_tokens` reports tokens written to the cache. `cache_read_input_tokens` reports tokens served from it, which is the evidence of a hit. `input_tokens` reports the tokens that were not cached.

```typescript
console.log(response.usage.cache_creation_input_tokens); // written to cache
console.log(response.usage.cache_read_input_tokens);     // served from cache
console.log(response.usage.input_tokens);                // uncached
```